`permissions.blockReadsOutsideWorkingDirectories` (Claude Code v2.1.257 or later) makes Claude's file tools refuse reads outside the working directories, and it can cause permission prompts for shell commands. With the setting on, the auto mode classifier can review shell commands that would otherwise prompt you. This holds in auto mode or plan mode, on a direct connection to the Anthropic API.